**`thread` with Message Batches and token counting**

The `thread` parameter turns on message threads, a beta feature of the Claude Messages API (header `message-threads-2026-08-12`) that holds a conversation on the server. It works with neither Message Batches nor token counting. A batch request item that includes `thread` ends with an `invalid_request_error` in the batch results. A token counting request that includes `thread` returns a 400 error. To get a token count for a threaded conversation, count the full conversation together with `system` and `tools`.